**Have MCP server config as JSON. Claude Code command to add it directly?**

Use the `add-json` subcommand, which Claude Code introduced in version 0.2.36 on April 2, 2025. It added MCP (Model Context Protocol) servers as JSON strings, in this form:

```
claude mcp add-json <n> <json>
```

The command took two arguments, shown as the placeholders `<n>` and `<json>`, and the JSON string went in the `<json>` position. Version 0.2.36 also brought a second way to add servers: `claude mcp add-from-claude-desktop`, which imported MCP servers from Claude Desktop. The first command fits a server definition that you hold as JSON, and the second fits servers already set up in Claude Desktop.